**Q: I handle leave for our team, and I heard that the Justworks connection for Claude covers time-off requests as well as balances. Is that right, and which tools do it?**

That is right. The Justworks Official MCP Server, which connects a Justworks account to Claude, gives HR admins access to both time-off balances and time-off requests, according to its Claude marketplace listing. It offers five time-off tools, or named operations. Balances are covered by `create_time_off_balances_report` and `get_time_off_balances_report_by_id`, one named for creating a balances report and the other for getting a report by its ID. Requests are covered by `list_time_off_requests` and `review_time_off_request_by_id`. The fifth tool, `list_time_off_policies`, is named for listing time-off policies.